Why does an AI tool write a fluent summary of one topic and then stumble on something that seems easier? Mei, a junior data analyst, keeps asking this, and her guesses about what the tool can handle are often wrong. She needs a realistic picture of how these systems work.

Claude Academy's "AI capabilities and limitations" is designed for that. It builds an accurate mental model of what large language models can and cannot do, and it covers five topics: next-token prediction, knowledge, working memory, steerability, and context limits. Mei can find it among the "Start here" items in the AI Fluency collection, next to "AI Fluency: Framework and foundations". That second item deals with how to collaborate with AI, while "AI capabilities and limitations" concentrates on the models themselves.